Which model gave the advice in a given response, and how many tokens did it read and write? For Messages API requests using the beta advisor tool, in which an executor model consults an advisor model, the answer sits in `usage.iterations[]`. Look for the item whose `type` is `advisor_message`: its `model` field holds the advisor's ID, such as `"claude-opus-5-6"`. Like the executor's items, it also reports `input_tokens`, `output_tokens`, `cache_read_input_tokens` and `cache_creation_input_tokens`. An executor item looks like this:

```json
{
  "type": "message",
  "input_tokens": 1348,
  "cache_read_input_tokens": 412,
  "cache_creation_input_tokens": 0,
  "output_tokens": 442
}
```